Solvers using a crossword app can tap for a one-word nudge or for a full explanation of the clue's wordplay. The developer assumed each change of reply length needed a fresh upload of the whole chat, and built it that way.

That workaround is unnecessary on Claude API message threads (beta), which store the conversation server-side. `max_tokens`, `stop_sequences`, `stream`, `metadata` and `service_tier` are free fields: each turn can set them differently. An explanation can stream, and the nudge after it can use a small limit:

```python
nudge = client.beta.messages.create(
    model="claude-sonnet-5-6",
    max_tokens=50,
    messages=[{"role": "user", "content": "Just a nudge for 14 across."}],
    thread={"type": "continue", "previous_message_id": previous_id},
    betas=["message-threads-2026-08-12"],
)
```

Other fields that have no thread rule of their own are free too. Fixed fields such as `model` and `thinking` must still match the create request. After a streamed turn, wait for `message_stop` before continuing.